**Loading `setup.sh` into a Claude Code cloud environment**

A Bash script saved as a text file such as `setup.sh` can be loaded into your own Claude Code cloud environment, provided it's no larger than 64 KB. Loading a file through **Choose file** overwrites whatever the script box held, and typing or pasting into the box is the alternative. Either way, you confirm with **Add environment** or **Save changes**. You reach the box by adding or editing the environment and selecting the **Setup script** row.